Moving a request from Claude Haiku 5.5 to Claude Haiku 4.5 can introduce advisor cache misses when thinking is on and nothing else changes. In the Claude API's beta advisor tool, the advisor model's cache needs a steady transcript. Haiku 5.5 retains all thinking turns unless told otherwise, as do Claude Fable, Claude Mythos, Opus from 4.5 onward and Sonnet from 4.6 onward. Haiku through 4.5, Opus before 4.5 and Sonnet before 4.6 fall back to `keep: {type: "thinking_turns", value: 1}`, which raises cost without harming the advice. This fallback is the default for `clear_thinking`, and an explicit `keep: "all"` overrides it.